# Design note: dropping a hand-written HTTP layer for the Anthropic C# SDK

**Context.** Our C# service calls the Claude API through its own wrapper for streaming, paging, retries and cancellation. We propose replacing it with version 12.0.0 (2025-12-10) of the Anthropic C# SDK.

**What earlier releases already supplied.** Version 0.1.0 (2025-10-27) added streaming methods and basic support for paginated endpoints. For unions, the types that hold one of several variants, it provided switch and match helpers and implicit casts. It also added implicit conversions to enums and let callers skip the params object when every parameter is optional.

Version 10.0.1 (2025-11-18) covered the rest of the wrapper's work with retries, cancellation tokens and per-resource headers. File handling can use the file download method and `HttpResponse.ReadAsStream`, both added in that release.

**Outbound headers.** Our gateway logs will show headers that the wrapper never set. Version 10.0.1 started sending `User-Agent`, `X-Stainless-Lang`, `X-Stainless-OS`, `X-Stainless-Arch`, `X-Stainless-Runtime`, `X-Stainless-Runtime-Version`, `X-Stainless-Package-Version` and `X-Stainless-Timeout`. The 12.0.0 release listed `x-stainless-retry-count` as an addition.

**Performance.** Asynchronous deserialization in `HttpResponse` was reported as an improvement in 11.0.0 (2025-12-01) and again in 12.0.0.

**Risk.** Those two releases, 11.0.0 and 12.0.0, carried the same breaking change: properties in the client moved to readonly types. Our prototype was written against a 10.x release, so its property usage needs a review before we merge.